**Should I make up fake `https://` links for database records, so that the `source` of each Claude search result looks valid?**

There's no reason to. In a Claude API `search_result` block (a piece of your own content that Claude can cite), `source` is a required string, but it doesn't have to be a URL. Any stable string works, including an internal identifier such as `kb://article-1234`. Pick a value that stays the same for a given record. Each citation carries the source and title that you provided, so the identifier comes back with the citation.

```json
{
  "type": "search_result",
  "source": "kb://article-1234",
  "title": "Troubleshooting Guide",
  "content": [{"type": "text", "text": "Check the configuration settings first."}],
  "citations": {"enabled": true}
}
```